**`costPriority`, `speedPriority` and `intelligencePriority`**

`costPriority`, `speedPriority` and `intelligencePriority` are the three capability priorities in Model Context Protocol (MCP) sampling model preferences. A server sets them when it asks the client for an LLM completion. Each is a normalized value from 0 to 1. A higher `costPriority` prefers cheaper models, a higher `speedPriority` prefers faster models with low latency, and a higher `intelligencePriority` prefers more capable models. Sampling is deprecated as of protocol version `2026-07-28`.

```json
{
  "costPriority": 0.3,
  "speedPriority": 0.8,
  "intelligencePriority": 0.5
}
```